A museum's lone developer, Hana, wrote a script that fetches her visitor-guide agent, copies every setting into a new request, edits one line and sends the whole configuration back. She fears that anything left out would be wiped.

The copying is unnecessary. On the beta Update Agent endpoint of Claude Managed Agents on Amazon Bedrock (`POST /anthropic/v1/agents/{agent_id}`), every body parameter is optional: `description`, `mcp_servers`, `metadata`, `model`, `multiagent`, `name`, `skills`, `system`, `tools` and `version`. A configuration field missing from the request keeps its existing value, so this body changes only the description:

```json
{"description": "Answers visitor questions about current exhibitions."}
```

`version` is the one parameter that is not a setting. It guards against concurrent overwrites, and leaving it out applies the update unconditionally.